A greenhouse supplier's Java developer wants Claude to check conditions before recommending frost covers. He also wants a hard cap on back-and-forth rounds, which he currently enforces with a counter and a `while` loop.

The Java SDK's tool runner (beta) runs tools when Claude calls them and has the cap built in. `client.beta().messages().toolRunner(...)` returns a `BetaToolRunner` and takes `ToolRunnerCreateParams`. Its builder accepts the opening request through `.initialMessageParams(...)` and the round limit through `.maxIterations(...)`. With `getWeather` as a tool he has defined and `claude-opus-5-6` as the model:

```java
BetaToolRunner runner = client.beta()
    .messages()
    .toolRunner(ToolRunnerCreateParams.builder()
        .initialMessageParams(MessageCreateParams.builder()
            .model(Model.CLAUDE_OPUS_5_6)
            .maxTokens(1024)
            .addUserMessage("Will Denver see frost tonight?")
            .addTool(getWeather)
            .build())
        .maxIterations(10L)
        .build());
```

Model, token limit, user message and tool all belong to the inner `MessageCreateParams`. He iterates with `for (BetaMessage message : runner)`.